Quarterly is the interval at which a support team's knowledge base entries should be reviewed and updated. Every entry also gets a date stamp, those mentioning particular product versions or features get flagged, and those that have stopped being relevant get archived. For searchability, entries carry tags for topic, product area and customer segment. These practices come under the heading Knowledge Base Hygiene in the `/customer-research` skill, from the customer-support plugin in Anthropic's knowledge-work-plugins repository.